# Variable reference: Claude Enterprise MCP tunnel on Docker Compose

A tunnel stack on a Linux host takes four values from `.env`. On networks with a forward proxy, it takes one more from `docker-compose.yaml`.

| Variable | Where | Value |
| --- | --- | --- |
| `TUNNEL_ID` | `.env` | The tunnel's ID, such as `tnl_01...` |
| `TUNNEL_DOMAIN` | `.env` | A domain such as `abc123.tunnel.anthropic.com` |
| `PROXY_IMAGE` | `.env` | The `tunnel-gateway` image, by digest |
| `TUNNEL_CLIENT_IMAGE` | `.env` | The `tunnel-client` image, by digest |
| `HTTPS_PROXY` | Compose `environment` | The forward proxy's address, starting with `http://` |
| `HTTP_PROXY` | Nowhere | Do not set it |
| `NO_PROXY` | Nowhere | Not needed |

**ID and domain.** A further install of an existing tunnel repeats that tunnel's ID and domain. Since the setup component cannot recognize a wrong domain, an Owner compares both values with the tunnel's page in claude.ai. Helm installs keep these values in `values.yaml` and need the same check.

**Images.** The default location is `us-docker.pkg.dev/anthropic-public-registry/images/`. After copying the release to a private registry, enter the addresses of your copies. For an image that you built for a forward proxy, enter `<repository>@<digest>` and sign in to your registry on each host.

**Forward proxy.** The setup component and the tunnel client both need `HTTPS_PROXY`, with a value such as `http://proxy.example.corp:3128`. `NO_PROXY` is unnecessary because only connections to Anthropic pass through the forward proxy. When the forward proxy requires credentials, prefer a rule that admits the stack without them.